OpenTelemetry export for Claude's Messages API (`/v1/messages`) produces spans whose zero data retention (ZDR) eligibility matches that of the feature that generated them. The export is not HIPAA eligible, although HIPAA organizations can export metadata. SDK spans travel directly from your environment to your exporter. After delivery, the service you chose holds the data outside Anthropic, and that service's retention and access controls apply.